A pub-trivia app writes questions with a budget model, and the results are uneven. One teammate suggests letting it consult a stronger Claude model for advice. Another goes further: with an advisor available, why not use the tiniest model on the market?

The first idea matches a documented exception in an eval-driven cost-reduction search, and the second overreaches. An advisor, a model that guides the one doing the work, pays off when that executor is genuinely weak, meaning below the lead's tier. The benefit has a floor, so it does not stretch to arbitrarily weak executors.

The case justifies a task-shape preflight, after which the pair must still beat the model×effort frontier, the cost and score that one model reaches by changing effort. On representative benchmark evals, a single strong model at the right effort beat every team shape; the trivia team should re-measure on its own eval.